**Is a file policy in Claude's browser toolset purely an upload filter? Our agent mostly downloads reports from a remote browser.**

It touches downloads as well. In the beta browser toolset of the Claude Python and TypeScript SDKs, a `BetaFilePolicy` does two things. For each upload, it vets the paths and the document IDs. For each download, it determines whether Claude sees the file's path.

Your setup needs one more decision, because a remote browser (one that shares no filesystem with the SDK's process) saves files on its own host. Have that browser refuse downloads unless its host has the confined download setup that the toolset calls for. If downloading reports is the task, put that setup on the browser's host first.